Every morning before his shift, Darnell, a delivery driver, opens several sites in turn: one for the forecast, one for headlines, and one for last night's basketball score. He would prefer to ask Claude for these things.

Claude's web search feature fits this routine, because it is meant for straightforward factual questions that take just one or two tool calls, such as a single search. Its typical uses match Darnell's list closely: checking the weather, retrieving recent news headlines, and getting up-to-date details like "who won the Lakers game last night?" Looking up info about a specific company, such as a business on his route, is another typical use.

With web search enabled, Darnell types each question in plain words. He has no need for Claude's research feature, which produces longer, in-depth reports from multiple sources.